Before a site migration, a freelance SEO consultant runs a Python script that fetches client URLs in parallel. Its totals vary between runs, and he would rather restructure the code than add guards around shared lists.

The recommended fix in Claude's web scraper review, from the Claude Cookbook memory tool tutorial (May 22, 2025, run with Claude Sonnet 4.6 as `claude-sonnet-4-6`), takes that route. Option 3 avoids shared state. It creates local lists, submits work to a `ThreadPoolExecutor`, and appends each finished result in the main thread only. The instance variables are assigned once, after all threads complete.

```python
results = []
failed_urls = []

with ThreadPoolExecutor(max_workers=self.max_workers) as executor:
    futures = [executor.submit(self.fetch_url, url) for url in urls]
    for future in as_completed(futures):
        result = future.result()
        if "error" in result:
            failed_urls.append(result["url"])
        else:
            results.append(result)

self.results = results
self.failed_urls = failed_urls
return self.results
```

Both `ThreadPoolExecutor` and `as_completed` are imported from `concurrent.futures`.